An employment litigator notices that a threatening letter from an ex-employee's lawyer is filed away from the case that later grew out of it. He asks why everything is not kept in one place, and how the two stay connected.

The `litigation-legal` plugin, from Anthropic's claude-for-legal repository, uses separate folders because each one has a distinct workflow. Matters, under `matters/`, are tracked in the portfolio. Demand letters in `demand-letters/` and received items in `inbound/` may or may not rise to a matter. Outside-counsel status drafts in `oc-status/` are periodic artifacts, produced weekly.

When items do relate, two mechanisms tie them together: the `related_matters` field and cross-links in `matter.md`, the file holding a matter's intake, theory and posture. The ex-employee's letter can stay in `inbound/` while those links connect it to the matter.